**Worked example: following one command through reg-gap-analysis**

Suppose an in-house lawyer who has installed Anthropic's ai-governance-legal plugin runs the example command that accompanies the reg-gap-analysis skill:

```
/ai-governance-legal:reg-gap-analysis "EU AI Act high-risk provisions"
```

Here the argument is a regulation name. Pasted regulatory text or an attached document would have been accepted in its place.

The skill's instructions send Claude first to the team's practice profile at `~/.claude/plugins/config/claude-for-legal/ai-governance-legal/CLAUDE.md`. Two parts of the profile have to be confirmed as populated: the regulatory footprint, which states what already applies, and the use case registry, which lists the AI the team is running.

Scoping comes next, as Step 1 of the workflow. Claude is to ask whether the provisions apply, when they take effect, and what about them is actually new. On the first question, the lawyer's company might be a builder that develops or provides an AI system, or a deployer that uses one. Because many AI regimes treat those two roles differently, the skill requires the role to be researched under the definitions of the regime at hand, with no assumptions.

On timing, one date is seldom enough. The skill points out that an enforcement date is often different from an effective date, and that many AI laws bring in their obligations in phases over 2-4 years. The lawyer should accordingly see live obligations kept apart from upcoming ones.

If the provisions turn out to apply, Claude is directed to extract their requirements, diff each against the current state recorded in the profile, and put the resulting gaps in priority order.